Launch Phenomenon is the first phase of a grades 3–5 science lesson in Anthropic's `k12-lesson-plan-creation` skill. The teacher presents a specific, puzzling observable event and does not reveal the explanation. Students are asked, "What do you notice? What do you wonder? What questions do we need to answer to explain this?" The driving question is posted, and the teacher makes an explicit link to prior lessons: "Last time we figured out ___. Does that help us here?"